**Finding out where a group came from**

Yusuf has inherited administration of a design agency's Anthropic organization. One group is unfamiliar to him, and he wants to know whether a person set it up directly or the company's sign-in system supplied it.

The answer is in `source_type`, a read-only String attribute of the `anthropic_beta_rbac_group` data source in the Anthropic Terraform provider, which is in public beta. The data source reads an RBAC (role-based access control) Group by its `rbac_group_id`, and `source_type` tells how that group was created. It has two available values:

- `"direct"`: the group was created directly, for example in the organization's admin settings.
- `"scim"`: the group was provisioned by the identity provider.

Yusuf supplies the group's ID and reads `source_type`. If it says `"scim"`, the identity provider provisioned the group. If it says `"direct"`, the group was created directly.